On Windows computers where Documents is redirected to OneDrive, a Claude for Government administrator reaches that folder with a variable like `%OneDrive%` or `%OneDriveCommercial%`, because `~/Documents` points only to the local copy in the member's profile. Work that generates a large number of files, Code sessions in Claude Desktop included, is a reason to also offer an unsynced local location, for example `~/ClaudeWork`. Both kinds of entry belong in **Allowed workspace folders**, the setting for which project folders members can pick.